Fiverr's MCP, an integration in the Claude marketplace for finding and hiring freelancers, provides seven tools. They are `find_freelancers`, `get_seller_profile`, `get_seller_reviews_summary`, `list_seller_gigs`, `list_seller_reviews`, `take_brief_to_mira` and `talk_to_mira`. The last two names refer to Mira, Fiverr's AI headhunter, who matches users with suitable freelancers or teams for more complex or ambiguous projects.